Ground crew, dispatchers and airline partners at a regional airport all use the same turnaround agents, with different permissions. The airport's engineers wrote a small service that makes those access decisions. Since its code isn't part of the agent release, they left it off the upgrade plan.

It belongs on the plan. A deployment of self-hosted Claude Managed Agents that uses its own authorization service must update two things for 0.20.0: the rules in that service and the deployment's settings. Skipping this has two possible results. The server doesn't start, which is obvious right away, or the rules allow more than intended, which a successful startup wouldn't reveal.

Make the settings edits in the new release's files only, because the old release doesn't start with a setting that it doesn't support.